`<organization ID>/review-cases/<id>.json` and `<organization ID>/review-responses/<case_id>.json` are examples of Safety Case file paths in a customer-owned Google Cloud Storage bucket for Enterprise Frontier Safeguards (EFS, in beta). The first segment is a folder named after your Anthropic organization ID. Access for your team to review these files or respond to cases isn't included in the setup file that the Claude Console provides, so you add it in Google Cloud IAM.